Hannah, an engineering manager at a music school, has booked a contractor to build custom video lessons for Android starting Monday. She wants everything the work depends on identified beforehand, so that the first days are not lost.

The Android Video SDK skill in the Zoom plugin, a partner-built Claude plugin in Anthropic's knowledge-work-plugins repository, lists four prerequisites for building with the Zoom Video SDK on Android. The first is Android Studio with a supported Gradle/AGP stack. The second is the Video SDK Android package, `mobilertc.aar`. The third is a backend token endpoint for Video SDK JWT generation, because session authentication uses a server-generated token. The fourth is a camera/microphone permissions flow with runtime handling.

Hannah can assign the endpoint to whoever maintains the school's backend, and ask the contractor to confirm the build stack, obtain `mobilertc.aar` and plan the permissions flow.